**Detecting the moment Claude moves from reasoning to answering**

*I'm pretty new to this. My app should show a "working" status until the real answer begins. Which signal in the Python stream tells me?*

Watch for events where `event.type == "content_block_start"`. In the Anthropic Python SDK, that event marks the beginning of a content block (one piece of the response), and `event.content_block.type` says which kind is starting, such as `"thinking"` or `"text"`:

```python
with client.messages.stream(
    model="claude-opus-5-6",
    max_tokens=64000,
    thinking={"type": "adaptive", "display": "summarized"},
    messages=[{"role": "user", "content": "Plan a database migration"}]
) as stream:
    for event in stream:
        if event.type == "content_block_start":
            if event.content_block.type == "thinking":
                print("status: working")
            elif event.content_block.type == "text":
                print("status: answering")
```

A Claude API response can also contain tool use, so these two branches do not cover every block.